After reviewing candidates in a conversation with Claude, a recruiter may want to act on what turned up. An application can be moved from one pipeline stage to another, tags can be added, custom fields can be set, and todos can be managed. These changes to Teamtailor data, which go beyond looking things up, are made through the Teamtailor plugin from the Claude marketplace.